**One Compliance API key for all linked Claude Enterprise organizations?**

*Question:* I made a Compliance API key as an Owner in one of our Claude Enterprise organizations, and it only covers that organization. We want a key that spans every organization linked to our parent. Possible?

*Answer:* It is possible if your parent organization is enrolled in Centralized Management. In that case, a parent Owner goes to admin.claude.com > API keys and creates Compliance API keys that cover every linked organization. What you ran into is expected: keys that Owners create with "+Create key" on the Organization settings > API page are limited to their own organization. Ask an Owner of the parent organization to create the broader key.